Editing a Word document that already exists is handled in Python under Claude's docx skill, an example in Anthropic's guide "How to create Skills." The tool it prescribes takes care of infrastructure setup automatically and supplies methods for manipulating the document. When a scenario is complex, Claude can work directly on the underlying DOM (the document's element tree) through the same tool. The skill calls this OOXML manipulation package the Document library, OOXML being the XML format of Word files.